**Seeing why Claude Code's auto mode classifier blocked a call**

*Q: Telemetry says blocked. Blocked for what?*

Read `classifier_category` on the `claude_code.tool_decision` OpenTelemetry event. It gives the policy or built-in rule that the auto mode classifier cited when blocking the call, written in lowercase with underscores. The Data Exfiltration rule, for instance, shows up as `"data_exfiltration"`.

You need Claude Code v2.1.301 or later and tool details turned on:

```bash
export OTEL_LOG_TOOL_DETAILS=1
```

Even then, two conditions must both hold. `classifier_verdict` has to be `"block"`, and the classifier has to have given exactly one name that Claude Code recognizes as a policy or built-in rule. Some blocks lacked it on older versions: server-side review blocks before v2.1.302, and blocks naming a policy before v2.1.323.